Release 2.0.0 of `anthropic`, the Python SDK for the Claude API, marks the point where the library began using Claude API version `2026-10-21`. No release that came before 2.0.0 uses that API version. The link exists because each major version of the SDK sends requests with the API version that was current at its release. Upgrade instructions appear in Anthropic's guide "Migrating to API version 2026-10-21".